To match a user-wide Claude Code revocation with that person's other entries in the Claude Compliance API feed, join on the tagged account ID, which looks like "user_01HX...". An email address will not be there to match on, because the revocation API accepts the tagged ID and nothing else. When a revocation covered all Claude Code credentials minted for a user, this ID is stored in the `user_id` field of the `claude_code_credential_revoked` activity.